A smaller peer group of truly comparable companies is preferred over a larger one padded with doubtful members. If it is unclear whether a company belongs among the comps, meaning the comparable companies being benchmarked, the company should be left out. Three perfect comps are rated above six questionable ones in this guidance, which comes from the comps-analysis skill in Anthropic's financial-services GitHub repository.